**Q: I'm writing the IAM policy for a self-hosted Claude Managed Agents server on Amazon Bedrock. Which actions does its role need for model calls?**

The answer depends on `inference.api` (`CMA_INFERENCE__API`), a `bedrock`-only setting that picks the Amazon Bedrock API carrying the calls.

The default, `invoke_model`, goes with `bedrock:InvokeModel` and `bedrock:InvokeModelWithResponseStream`. The other value, `messages`, uses the Claude in Amazon Bedrock (`bedrock-mantle`) endpoint. With `messages`, the server's AWS role needs `bedrock-mantle:CreateInference` in place of those two actions.

Decide on the API before you write the policy, and update the role if you switch later. The choice also changes the default of `inference.model_id_prefix`, the text put before each model ID, from `us.anthropic.` to `anthropic.`.